**Why a sharing option disappeared in Cowork**

Helena, a marketing analyst, built a live artifact in Cowork in Claude Desktop and went to share it with a colleague. A sharing option she remembered was gone, yet an artifact she had shared the month before still offered a link. She assumed the app was broken.

A change in Claude Desktop v1.44121.1 (2026-09-02) explains both observations. Live artifact sharing in Cowork was changed to follow the organization's Artifacts setting and its sharing policies. Members no longer see sharing options that their organization has turned off. Artifacts that were already shared keep two actions, Copy link and Unshare.

Helena can therefore still copy the link to the older artifact or withdraw it with Unshare. For the new one, the choices she sees depend on what her organization allows.